Priya builds inventory software for a furniture wholesaler and is preparing her first pull request to the official Anthropic SDK for C# (`anthropics/anthropic-sdk-csharp`). Her change needs a small utility class that only the SDK itself will call, and the folder full of helpers looks like the obvious home for it.

The repository's CLAUDE.md points her elsewhere. `Anthropic.Helpers` is the curated helper surface that users import into their own applications, and it has public sub-namespaces such as `Anthropic.Helpers.Beta`, which holds the tool runner. Because users import it, new internal plumbing shouldn't be added directly to `Anthropic.Helpers`. Priya's class belongs in `Anthropic.Core` if it is a cross-cutting internal. If it serves a single feature, it goes in an internal sub-folder and sub-namespace next to that feature, as `Helpers/Fallbacks/*` does.